A Slack channel can have Claude Tag open a session in a thread whenever a workspace member posts a new top-level message. Despite the claude.ai label, **Start a thread session for every top-level message**, certain messages don't start a session. Availability also varies: an organization might not have the mode, and a channel where Claude hasn't been used can't take it. In the Claude Tag API (beta, Claude Enterprise only), the `reply_mode` value for this behavior is `{"type": "thread"}`.